**Building an activity feed without exposing reasoning**

A developer is adding a live activity panel to a mobile-app scaffolding agent that runs on Claude Opus 5.6. She wants users to follow the work, longer status notes included, without seeing the model's reasoning.

A beta display option on the Claude API fits. Claude Opus 5.6 sends updates longer than a sentence or two as progress-update `thinking` blocks, which are empty unless requested. Two steps make them visible.

First, use the `thinking-display-updates-2026-08-18` beta and send:

```json
"thinking": {"type": "adaptive", "display": "updates"}
```

Every progress-update block then contains a summary of its update, while the reasoning remains hidden.

Second, have the panel show all `text` blocks, which carry the plan and most short updates, along with each `thinking` block that has text.